**Where does the filtering code run if my `tools` list contains only `web_search`?**

*Newish to Claude. I keep thinking I've forgotten a piece.*

Nothing is missing. Dynamic filtering, where Claude uses code to filter search results before they reach its context window, runs web search from inside code execution, and the API provisions that code execution for the request automatically.

The mechanism is the tool's `allowed_callers` field, which controls whether web search is called directly or from code execution. On `web_search_20260209` and later it defaults to `["code_execution_20260120"]`, so you don't need to add the code execution tool to `tools`. Code execution calls made this way carry no additional charge beyond standard token costs. Dynamic filtering is available with Claude 4.6 and later models and Claude Mythos Preview.